**Scenario: watching a session that a TypeScript service started**

Priya maintains a service written with the Anthropic TypeScript SDK. It uses Managed Agents, whose SDK support is beta and spans `/v1/agents`, `/v1/sessions`, `/v1/environments` and related resources. One afternoon she wants to see what a particular session is doing.

She begins in the code. Two namespaces matter:

```typescript
client.beta.agents
client.beta.sessions
```

Agents are handled through the first and sessions through the second. A teammate who works in Python and Ruby confirms that those SDKs use the same two paths. When Priya is unsure of a class name, she searches the SDK repository for `beta.sessions` and `BetaManagedAgents`; in another language she would search for that language's equivalent namespace.

Reading code doesn't show her the live session, and she would rather not build a viewer. The Anthropic CLI, `ant`, already has one: `ant beta:sessions connect`. It opens the session interactively in her terminal, she moves around with its keybindings, and when it prompts her about a tool call she chooses to allow or deny it.

Later she wants a view other than the terminal one. Adding `--web` to `ant beta:sessions connect` gives her a local viewer for the same session. Her first impulse is to save its address in the team's notes, but the viewer comes with rules about its URL and its lifetime, so she checks those rules before treating the address as something reusable.